The same line of PHP works on Tomas's laptop and fails on the staging server of his podcast show-notes generator, where it wants an argument that he never had to supply:

```php
use Anthropic\Beta\Agents\BetaManagedAgentsWebSearchToolConfigParams;

BetaManagedAgentsWebSearchToolConfigParams::with(enabled: false);
```

The first thing to compare is the installed version of `anthropic-ai/sdk` on each machine. Anthropic's PHP examples for Claude Managed Agents need PHP SDK 1.0.0 or later. Releases before 1.0.0 require a `type:` argument on most `::with()` calls, the static methods that build typed parameter objects such as the tool configuration above.

If staging is locked to a pre-1.0.0 release, Tomas has two options. He can move it to 1.0.0 or newer, where the examples run as written, or he can stay on the old release and supply `type:` wherever its `::with()` methods require it.